**Clarifying questions in Claude for M365 telemetry**

Clarifying questions with answer choices are questions that Claude puts to the user in Claude for M365 (Claude for Excel, PowerPoint, Word, and Outlook), offering options to pick from. A session reconstructed from the OpenTelemetry spans at a custom collector does not contain these questions. The user's answers to them are missing as well. The span tree still gives each turn's prompt and the tool calls that have `agent.tool_execution` spans, but not this exchange.